After a museum's archive-scanning job reports success, its worker keeps emitting cleanup messages about temporary files. The assistant's event handler forwards everything that it receives to Claude, including these stragglers.

The handler needs a cutoff. With async tools on the Claude Messages API, a call is answered first with a `tool_result` whose `status` is `"running"`, may get further running results as progress, and ends with a final result. Once the final result is sent, send nothing more for that call. Drop any output that arrives later.

```json
{ "type": "tool_result", "tool_use_id": "toolu_01", "content": "Job 88 finished. 412 pages scanned." }
```

This block has no `status`, so it's the final result. The application is the party that tracks running calls, so mark `toolu_01` as ended when sending it and discard later events for that ID. Output that Claude must see belongs in or before the final result.